The `portfolio-rebalance-review` skill in Anthropic's Claude for Financial Advisors plugin instructs Claude to "Take the advisor's grain literally." Grain here means the level of the review's subject, and both a household and a single account are valid. Firms set the level, since they vary in whether compliance and risk tolerance are judged at household or account level. "The Harrington IRA" means that account, and "the Harringtons" means the household. Claude is not to silently widen a named account to its household or narrow a household to one account. The named subject defines the drift denominator, the flags and the memo.